The MCP connector in the Claude API has server name rules on Claude Sonnet 5.6. A name fails with a 400 error when it's empty, when it's too long, or when it holds an unsupported character, as the colon does in `localhost:8080`. The error message spells out the limits. Short names built from ASCII letters, digits, hyphens and underscores, like `example-mcp`, can stay as they are. For any name outside that pattern, send Claude Sonnet 5.6 a request listing the server to see whether it's accepted.